**Q: Devices on our Claude for Government tenant get no settings. `bootstrapUrl` ends in `/gateway-api/bootstrap`. Cause?**

The address itself is the cause. Claude for Government release 2026.11.10.1 removed `/gateway-api/bootstrap` as a breaking change, and a device whose `bootstrapUrl` ends in that path gets no settings. Point each device's `bootstrapUrl` at the documented address, which has `/user` in its path:

```
Removed:    .../gateway-api/bootstrap
Documented: .../gateway-api/user/bootstrap
```

Check the `bootstrapUrl` value on every device, because any one that still ends in `/gateway-api/bootstrap` goes without settings until it uses the address ending in `/gateway-api/user/bootstrap`.